**How does the Claude Cookbook RAG guide decide whether an answer is right? String matching?**

No, it uses a model as the judge. The Claude Cookbook guide "Retrieval augmented generation" (published July 2, 2024) runs its end-to-end evaluation over 100 questions. For each one, the judge compares the Generated Answer, which is the retrieval augmented generation (RAG) system's output, with a reference called the Correct Answer. It then writes its reasoning in an `<explanation>` and a true/false verdict in `<is_correct>`, both wrapped in `<content>` tags:

```
<content>
<explanation>The Generated Answer is correct. ...</explanation>
<is_correct>true</is_correct>
</content>
```

In the recorded run, Claude 3.5 Sonnet was the judge and Claude 3 Haiku generated the answers. The guide warns that a full evaluation takes a while and may hit rate limits, depending on your usage tier.